**The bullet-indentation prompt for Claude Opus 5.6**

The bullet-indentation prompt is one sentence added to the system prompt so that Claude Opus 5.6 keeps quotes and code blocks attached to their list items:

```text
When a quote or code block belongs to a bullet, indent it under that bullet so the list stays one list.
```

Without it, Claude Opus 5.6 can leave the block at the end of a bullet unindented, which splits the list. Add the sentence if you see this behavior. It stopped the splitting in Anthropic's testing.